Inside an isolated container or VM, and only there, you might want Claude Code to act on nearly everything with no permission prompts. One permission mode is intended for that environment. Even in it, a few actions aren't auto-approved, and any deny rule you wrote to block a tool keeps working. The mode's config value is `bypassPermissions`.